A request that arrives through an MCP tunnel on Claude Platform (research preview) still has to be decrypted and delivered to the right MCP server in your private network. Its hostname determines which of these upstream servers receives it, and upstream IPs are checked against an allowed range. The component that ends the inner TLS session from Anthropic's back end, performs the IP check and does the hostname routing is the proxy, supplied by Anthropic and run by you alongside cloudflared.